**Claude Tag controls that stop DMs from members without a Claude account**

Claude Tag has three controls that stop Claude from answering one-to-one DMs from Slack members without a Claude account on your organization's bill. You can turn on the restriction toggle, turn off **Allow direct messages**, or turn off the workspace's switch: **Enable Claude Tag in this workspace**, or **Respond in all channels** (or **Respond in channels**) for a workspace that follows the **Slack** page. Each control applies to members who have already started, and each one changes something beyond these DMs.